**Scaling by hand, then hitting a conflict at upgrade time**

Before a ticket sale, an events company's engineer changed the number of agent servers directly on the cluster, bypassing Helm. At the next upgrade, Helm stops and reports a conflict.

In self-hosted Claude Managed Agents on Kubernetes, a Helm conflict on `.spec.replicas` means that the number of replicas was last changed by something other than Helm. His manual scaling fits that description.

The fix has a condition, so he reads the error closely first. When `.spec.replicas` is the only field in conflict, he runs the same command again and adds the flag `--force-conflicts`. This remedy applies to that single-field case, which is why he confirms that the error lists no other field before adding the flag.